A translator who owns a small agency finds two appealing government notices. One suits her perfectly but is due in four days, and she must first register on a submission website. The other is a contract coming up again, currently held by a company that seems settled in the role. Should she chase either?

The opportunity filter in the grant-rfp-writer skill, part of Anthropic's Small Business plugin, speaks to both cases in `opportunity_sources.md`. Its fifth check is deadline feasibility, and the file says a good fit due in four days with a portal registration requirement is a no. Fit alone does not rescue the first notice.

The sixth check is incumbent presence. The file says a recompete with a happy incumbent is usually a no. That verdict is softer, "usually" rather than always, but it weighs against her second notice.